**Do I have to export static access keys to sign requests to Claude Platform on AWS? My app runs on EC2.**

No, environment variables are one option among several. For SigV4 (AWS request signing), configure credentials with a method that your SDK supports. The AWS default credential provider chain includes:

- The EC2 instance metadata service (IMDS), which matches your setup
- ECS container credentials
- Web identity (`AWS_WEB_IDENTITY_TOKEN_FILE` and `AWS_ROLE_ARN`) for IRSA and GitHub Actions
- The shared config file `~/.aws/config`, including SSO and `credential_process`
- The shared credentials file `~/.aws/credentials`
- Environment variables: `AWS_ACCESS_KEY_ID`, `AWS_SECRET_ACCESS_KEY`, `AWS_SESSION_TOKEN`

Check that the credentials work with:

```bash
aws sts get-caller-identity
```